On EU AI Act implementation, the AI Governance Currency Watch in Anthropic's AI Governance plugin (anthropics/claude-for-legal) gives two places to check. For implementing acts, it points to EUR-Lex for the latest Commission implementing regulations on conformity assessment, standards and the AI Office. For national transposition, it names Germany, France, the Netherlands and Ireland as the most active countries as of May 2026 and says to consult national DPA sites.